To keep a Claude Code conversation from filling with the output of noisy commands, either add quiet flags to those commands or run them in a subagent. The reason is persistence. Whatever a command prints joins the conversation the same way a file does, and it remains for the whole remainder of the session. This recommendation comes from Lydia Hallie's August 2026 article for Anthropic on getting the most value from Claude Code tokens.